# Worked Example: Getting an Oversized Design System Into Claude

Tomas can edit a design system that failed to move from standalone Claude Design to Claude, where design systems are artifacts. He opens it in the standalone version and clicks "Check" on the card "Check whether this design system can move to Claude."

**First check.** No files are listed. The card says "It's too large. Make it smaller." That message means that the design system as a whole is too big. Tomas begins with the uploads folder, which often holds duplicate files, removes what he doesn't need, and clicks "Check again."

**Second check.** The card now names individual files, and he handles each group by its label:

- A video that is too large for an artifact: he shrinks it, though removing it would also work.
- A logo with a name an artifact can't use: he renames it.
- A file of a kind an artifact can't hold: he converts it, with removal as the alternative.
- A file that can't be opened: he saves it again, and would remove it if that failed.

Three other labels could have appeared. Files that can't go in a design system artifact must be removed, and so must files with contents missing. Files with characters that can't be read are fixed or removed.

**Third check.** The card says "Nothing found in the way." The design system can now be moved the same way as a project.

**Result.** In Claude the remaining files are as Tomas left them, and Claude can use the design system at once. Its page offers only the overview and files, and its pages display as code instead of running.